**Q: I've reordered my Claude API prompt so the fixed parts come first and the volatile parts last. Am I done, or is there more to caching?**

Two steps remain. First, place `cache_control` breakpoints (`{"type": "ephemeral"}` on a content block) at the stability boundaries, the points where more stable content gives way to less stable content. For a large system prompt shared across requests, that means the last system text block, which also covers `tools`.

Second, audit the code for silent invalidators: things that alter the prefix bytes without being obvious. A timestamp, JSON keys emitted in a different order, or a different tool in the list is enough. Since caching matches exact bytes, any such difference invalidates every breakpoint at or after its position.